**We already classified our retail app's shopping helper as non-promptable. What's left to build before we offer Enterprise Frontier Safeguards (EFS) on Claude Platform?**

Check that the limit is actually enforced. An offering is non-promptable when it reliably restricts what end customers (your own customers) can instruct Claude to do, what they get back, or both. Guardrails in your product create that restriction, and a system prompt can't do it alone. For a shopping helper where people ask in their own words, your product must ensure they receive only listings from your catalog. Without that enforcement, the "limited output" answer doesn't count. If you're unsure, tell your Anthropic account team before launch what customers enter, what they see, and how you enforce the limit. Treat the offering as promptable until they answer.